A parser that fails on any event name it has never seen is fragile when it reads a streaming Claude Messages API response. Stream consumers are expected to cope gracefully with unrecognized server-sent event types. The reason lies in the Claude API's versioning policy, under which Anthropic may introduce additional streaming event types beyond the ones that a given integration was written to process.